**`user.custom_tool_result`: the answer to a custom tool call**

`user.custom_tool_result` is the event a client sends once a custom tool has finished, in a Claude Managed Agents (beta) session with async tools. It completes a three-step sequence. First an `agent.custom_tool_use` event arrives on the event stream. If the call is allowed, the client launches the tool and continues reading the stream while the tool works. On completion, the client sends the result event.